The GitHub repository anthropics/cwc-long-running-agents, titled "Harness Primitives for Long-Running Claude Agents", was built as the take-home for the Long-Running Agents station at Code with Claude 2026. It holds short hooks and a subagent for Claude Code that show how a long-running agent's work can be checked and continued. Its README warns in bold: "These are example ingredients, not a turnkey harness." The README also labels the repo an event demo, which is not maintained and does not accept contributions.